**The `origin` field of `GET /keys` is informational**

`origin` in the response of `GET /v1/compliance/transparency_log/keys` is informational and must not be the value a checkpoint is compared against. In the beta Access Transparency transparency log (Compliance API), you derive the expected origin yourself as `axt.anthropic.com/<organization UUID>` and require the checkpoint's signed origin line to equal it, which shows the checkpoint belongs to your organization. The other required check is a valid signature by a key in Anthropic's published key fingerprints, which shows that Anthropic's transparency log service produced it.